**When an agency must distribute Claude Desktop updates itself**

Automatic application updates for Claude Desktop in Claude for Government depend on hosts that some agencies block at the network edge, and such an agency takes over update distribution. Users there can still sign in and reach model inference, since those functions and configuration rely on hosts elsewhere, though standard-installer devices also lose `downloads.claude.ai`, their source of required components. The blocked domains that cause this are `*.claude.ai` and `*.anthropic.com`.